**No need to track which model was writing at the pause**

Suppose a turn starts on `claude-opus-5-5`, moves to a fallback model after a refusal, and then pauses. The continuation goes to the fallback model, since the model that paused carries on. The client doesn't rename anything to make that happen. With server-side fallback and the Resumable Messages beta both in use on the Claude API, the request that resumes the turn still names `claude-opus-5-5` in `model` and sends the same `fallbacks` as before.